**Is there a parameter to turn on output marking?**

No code change is involved. Requests and response handling stay exactly as they were, according to the September 1, 2026 announcement. Text written by Claude Mythos 5.1 or Claude Fable 5.1 comes with Anthropic's text watermark. For media, the conditions are narrower: the file must be a supported audio, video, or image file, created by Claude via the code execution tool, and downloaded with the Files API on the Claude API. Files meeting those conditions carry C2PA Content Credentials.